A facilities manager hears that his employer may host Claude in the building he looks after. Before the planning meeting, he needs to know what his side must supply and whose standards the installation will follow.

The arrangement is Claude via AWS AI Factories, in which AWS builds and operates a dedicated deployment inside a customer's own data center. The customer provides three things: the data center space, the power, and the cooling. Those are the items for his list. AWS, for its part, holds the deployment to the same security and operational standards as any AWS Region. So although the equipment sits in his building, AWS runs it to the standards it applies in its own Regions.